**If Claude opens or edits a file during a computer use session, does a copy of that file live on Anthropic's servers afterward?**

The file is captured and stored in your environment, not by Anthropic. Computer use is a client-side tool, meaning your application executes each action Claude requests on a machine you control. That covers every artifact of the session: screenshots, mouse actions, keyboard inputs, and files.

The API call is a separate matter. Screenshot images and action requests travel with the call, and Anthropic processes them in real time to produce Claude's next step. How long those API requests are retained is set by the API and data retention policy, so check that policy for the request side.